**Runbook: from a partner's GitHub sample to a browser you care about**

Use this runbook when adopting a partner-published driver for the browser toolset, which is in beta in the Anthropic Python and TypeScript SDKs. The driver operates the browser. The SDK runs the checks that you configure and forwards each passing call from Claude to the driver.

**Step 1: pick a provider.** Three partners publish browser toolset drivers. Browser Use has one, Browserbase has a Stagehand driver, and E2B has one.

**Step 2: open that partner's code.** For Browserbase, the repository is `browserbase/claude-cua-toolset`. The Browser Use quickstart sits in `browser-use/browser-use` at `examples/integrations/toolsets-for-claude`. E2B's example is in `e2b-dev/e2b-cookbook` at `examples/anthropic-computer-use-orangehrm-js`. Install and set up the driver as the provider's own docs describe.

**Step 3: run on a throwaway browser.** Pass the driver instance itself as the `tools` entry of the tool runner, for example `tools=[browser]` in Python with `model="claude-opus-5-6"`. The runner never closes the toolset, so close it yourself when finished.

**Step 4: write a URL policy.** This is a check that you configure for `navigate`. If none exists, the SDK checks no URL at all. When the provider hosts the browser, also read Anthropic's guidance on remote and hosted browsers.

**Step 5: review the browser profile.** Go through the accounts that it is signed in to. For each, ask whether you would hand Claude that account's data and actions. Where the answer is no, use a profile that is not signed in to it.

**Gate.** Steps 4 and 5 must both be complete before the driver runs against anything other than a throwaway browser.